**Reading "500" correctly on a spending cap**

Someone who enters "500" as a spending limit in Claude Managed Agents (beta) has capped the cost at five dollars, because the unit is the cent. Work out the expected cost of a run, convert it to cents, and apply the cap to every session and every deployment. The setting that holds the cap is `budget` (`Budget` when writing C# or Go).